Kwame is a technical writer documenting his university lab's Terraform modules. A researcher asks him which details about a skill can be read back after a lookup, and he wants a complete list for the lab wiki.

The `anthropic_skill` data source, part of the Anthropic Terraform provider (`anthropics/anthropic`, in public beta), reads a skill and exposes six read-only attributes: `created_at`, `display_name`, `id`, `latest_version_id`, `source` and `updated_at`. Read-only means that a configuration can reference these values but cannot set them. The two timestamps record creation and the last update, `display_name` is the human-readable label, and `id` is the unique identifier. `latest_version_id` names the newest Skill Version, while `source` says where the Skill comes from. Kwame adds a short example to the wiki for a data source that the lab has named `lab`:

```hcl
output "skill_label" {
  value = data.anthropic_skill.lab.display_name
}
```